Prompts, responses, and tool activity from a Claude Cowork or Claude Code session can be retrieved together as one session record. The record takes the form of a consolidated transcript that is hosted on the server, and there is one for every session. Compliance and security teams obtain it from the session endpoints that Anthropic added to Claude's Compliance API in August 2026.